Request metadata headers in the Model Context Protocol (MCP) Streamable HTTP transport, revision 2026-07-28, are HTTP headers that mirror selected fields of the JSON-RPC body. They let intermediaries such as load balancers, gateways and observability tooling route and inspect requests without parsing the body. In a `tools/call` request, for example, `Mcp-Method` repeats the `method` field and `Mcp-Name` repeats `params.name`:

```http
MCP-Protocol-Version: 2026-07-28
Mcp-Method: tools/call
Mcp-Name: get_weather
```